**Q: What kinds of things can show up as the affected entity in Claude Enterprise audit logs, and what extra details come with each?**

The `type` field of `entity_info` takes one of seven `AuditEntityType` values, each with its own metadata:

- `account` (a user account): `email_address`
- `invite` (an invite to join a team or organization): `role`
- `chat_project` (a project consisting of chats): `is_private`, its visibility
- `chat_project_document` (a document in a project's knowledge base): `project_uuid`
- `chat_conversation` (a chat with Claude, standalone or in a project): `project_uuid`, if it belongs to a project
- `file` (a file uploaded to Claude): no metadata
- `sso_connection`: `connection_type`, `state` and `domains`

Metadata is included when available, so the field can be empty.